A self-hosted Claude Managed Agents server is a server that runs Managed Agents outside Anthropic's hosted service while presenting the same API as that service. Code calls it with the official SDK, with cURL, or with the `ant` CLI. Compared with calling the hosted service, exactly two things differ. The base URL becomes the address of your server, and the credential becomes the server API key, which takes the place of a Claude API key.